**Decision guide: first-pass screens in the IP Counsel Plugin (`ip-legal`)**

Anthropic's claude-for-legal repository includes an IP Counsel Plugin with several screening commands. The right one depends on the question being asked.

**A mark has been proposed.** Run `/ip-legal:clearance [mark]`. This is first-pass trademark clearance, made up of a knockout and a confusion analysis. An attorney still signs off.

**A product may run into another party's patent.** Run `/ip-legal:fto-triage [product / claim scope]`. FTO stands for freedom to operate, and the triage asks whether the product is blocked by someone else's patent. The command surfaces blocking references for attorney review.

**An invention disclosure has arrived.** Run `/ip-legal:invention-intake [disclosure]`. It gives the disclosure a first-pass screen on six points: novelty, obviousness, §101, bar dates, detectability and strategic value.

**Patent claims need to be written.** Take this to a patent agent or patent attorney, because the plugin does not draft claims. Its README regards patent prosecution with claim strategy as a specialist craft that "should not be outsourced to a generalist tool." The README lists the plugin's patent work as limited to FTO triage, review of IP clauses in agreements, portfolio renewal tracking and infringement triage.

**A result is ready and someone wants to rely on it.** Send it to a lawyer first. According to the README, each output is a draft for attorney review that is cited, flagged and gated, and it is not a legal conclusion. The plugin's share of the work is to read the documents, apply the user's playbook, find the issues and draft the memo. Reviewing, verifying and deciding belong to the lawyer.